**Connector permissions in Claude: whose access applies?**

*Q: If I hook Slack up to Claude, can a coworker use Claude to read channels they were never added to? That worries me a bit.*

With a normal connector, no. Claude takes on each person's own permissions from the connected service. A file, channel or record that your coworker can't open in Slack, Google Drive or another source system stays out of reach when that coworker asks Claude for it.

One exception matters. A custom connector set up with a shared credential doesn't follow each individual's access. It can reach anything that the shared credential can reach. If your team runs such a custom connector, look at what that credential is allowed to see.